Fatima manages a platform team and wants to nominate one of her engineers to head a Model Context Protocol (MCP) community group. He is skilled but discovered the project last month, and she wonders whether talent is enough.

SEP-2149 (created 2025-01-15, Final) sets requirements for every Working Group Lead and Interest Group Facilitator, Facilitator being the Interest Group name for a Lead. The person must hold at least Member status on the MCP Contributor Ladder, the org-wide set of contributor roles defined in SEP-2148. They must have demonstrated sustained engagement with the group's scope area, be able to facilitate across organizational boundaries, and commit to running the group's operations. Fatima should check her engineer against each point, beginning with Member status and his engagement record. As a Final SEP, it is a historical record; the current MCP specification and changelog are authoritative.